**Q: Our org has about 200 members. If I copy a Claude Admin API snippet with `limit=10`, am I silently dropping 190 of them?**

You'll get all of them. In the Python SDK, a `for` loop over an Admin API list result fetches more pages as needed, so `limit` sets how many items each page holds, not the total. The same behavior applies to the lists of organization members, invites, workspace members and API keys.

The reverse case needs care: when you really want only 10 items, stop the loop yourself.

```python
client = anthropic.Anthropic()

for count, user in enumerate(client.organization.users.list(limit=10), start=1):
    print(f"{user.id}: {user.email} ({user.role})")
    if count == 10:
        break
```

Remove the `if` and `break` lines and the loop prints every member.